**Adding an MCP toolset partway through a Ruby tool runner run**

*I figured that passing an `mcp_toolset` definition to `add_tools` would register the MCP server too. Is that all the Anthropic Ruby SDK's beta tool runner needs?*

No, the definition alone is not enough. `#add_tools` is the runner method that sends a new tool definition as a message mid-conversation, under the `inline-tools-2026-09-15` beta that you pass in `betas:` yourself. An `mcp_toolset` definition also needs its server listed in the `mcp_servers:` parameter, and `#add_tools` doesn't change `mcp_servers:`. Getting the server into that parameter is your job, separate from the `#add_tools` call, so make sure `mcp_servers:` includes the server that the toolset depends on.